`CLAUDE_CODE_OVERLOADED_RETRY_BASE_DELAY_MS` is an environment variable added in Claude Code 2.1.292. It concerns requests that come back as overloaded, which is status 529. Claude Code retries such requests with a backoff, and this variable sets a longer base delay for that backoff. Anthropic's changelog lists it among the release's additions.